A bookkeeper named Declan has Claude sort expense descriptions into categories. He has room for a few samples in his prompt and is about to fill it with obvious ones like "printer paper" and "train ticket". His real worry is the odd entries, such as a lunch bought on a train.

Multi-shot prompting, which means giving Claude several sample input/output pairs in the prompt, shines on edge cases. The examples should therefore focus on the corner cases Claude might struggle with or otherwise misclassify. Declan spends his samples on the ambiguous entries, each with the answer he wants:

```
<sample_input>
Sandwich and coffee bought on the train to the client site
</sample_input>
<ideal_output>
Meals
</ideal_output>
```

The pair gives Claude a pattern for an entry that could fall into two categories.